**Q: I'm building a small internal CLI where people type a family name like `opus` and the tool picks the Claude model ID. What should plain `opus` map to?**

Map it to `claude-opus-5-6`, the ID for Claude Opus 5.6. An unversioned "opus" and an explicit "opus 5.6" both resolve to that same string, so your lookup can hold two keys with one value. In Python:

```python
MODEL_IDS = {
    "opus": "claude-opus-5-6",
    "opus 5.6": "claude-opus-5-6",
}

m = client.models.retrieve(MODEL_IDS["opus"])
m.id
```

The `client.models.retrieve` call queries the Claude Models API, which returns live details about a model. Keep the mapping as a list of exact IDs. Building an ID from the user's text risks an incorrect string, which causes an API error.